# Choosing a tool in the Avanquest PDF API Extension

This guide matches common PDF jobs to the tools of the Avanquest PDF API Extension, the Claude marketplace plugin that connects Claude Desktop to the Avanquest PDF API. The marketplace listing presents the tools by name, and the matches below follow those names.

**When the content is needed in another format.** Use `pdf_convert_to_word`, `pdf_convert_to_powerpoint` or `pdf_convert_to_excel` for Word, PowerPoint or Excel output. For text, choose `pdf_to_text`, and for JSON, choose `pdf_to_json`.

**When the file's structure or size has to change.** Several PDFs are joined with `pdf_merge`, and one PDF is divided with `pdf_split`. Compression is the job of `pdf_compress`. Unwanted pages are removed with `pdf_delete_pages`, while `pdf_rotate` handles rotation and `pdf_resize` handles resizing.

**When the document needs a password, a mark or a signature.** A password is set with `pdf_password_protect`, and `pdf_unlock` is the tool for unlocking a PDF. To place a watermark, pick `pdf_add_watermark`. Signing goes through `sign_pdf`.

**When the goal is to examine the PDF or pull material out of it.** Four tools belong to analysis and extraction: `pdf_analyze_tag`, `pdf_insight`, `pdf_document_extract` and `pdf_ocr`. OCR in the last name stands for optical character recognition.

Jobs that begin with a file that is not yet a PDF fall to a separate group of three tools, `html_to_pdf`, `img_to_pdf` and `txt_to_pdf`.